**Seeing the HTTP exchange, or changing where it goes**

To check exactly what the `ant` CLI sent to the Claude API and what came back, a developer can have the full request and response printed to stderr by adding the global flag `--debug`. Pointing a command at a different API base URL is a separate need, met by the global flag `--base-url`. The two can appear together, which shows the HTTP traffic for the overridden address:

```bash
ant models retrieve --model-id claude-opus-5-6 --base-url "$API_URL" --debug
```

`API_URL` is an example shell variable holding the URL.